**Q: What's actually in the Binder Gauntlet developability reference panel? How many proteins, and what kinds?**

A: The panel holds 24 proteins, all with public sequences. It appears in `binder-gauntlet/backtests.md`, the back-tests page for Binder Gauntlet in the anthropics/life-sciences repository, and it gives reviewers computed descriptor ranges to read de novo miniprotein designs against. Sixteen of the proteins are marketed or clinical-stage, and eight are research proteins. The research group mixes published de novo binders and folds with engineered scaffolds. Those scaffolds stand in for clinical scaffold drugs of the same classes, because the sequences of those drugs are not public. No reference protein was assayed for the page, so every value attached to these proteins is computed.